Organization webhooks on the Claude API (beta) do not replay events lost to an encryption key outage. When Anthropic can't deliver an event because the default workspace's customer-managed encryption key is unusable, it drops the event and never sends it afterward. The affected endpoints remain enabled throughout, and deliveries start again once Anthropic can use the key. At that point, catch up by checking the resources behind the event groups you use.